After a long debugging conversation, a game developer's agent delegates a side investigation to a helper, which knows nothing about the last hour of discussion. He has been pasting summaries of the history into each handoff.

In the Claude Agent SDK, an ordinary subagent (a separate agent instance spawned by the main agent) starts fresh and doesn't receive the parent's full conversation history. File paths, error messages and decisions have to go into the Agent tool's prompt string. A fork is the exception: it is a subagent that copies the conversation so far instead of starting fresh.

From Claude Code v2.1.302, Claude can start forks in an application with nothing configured. It does so by calling the Agent tool with `subagent_type: "fork"`. The fork's intermediate tool calls and results still stay inside it, and only its final message returns to the parent.